Players of a text adventure game chat with a Claude-driven narrator for hours. The developer's home-made code deletes the oldest turns and restarts the conversation whenever the narrator's instructions change between chapters.

The game runs on Claude Models on Google Cloud (Anthropic managed), the Claude API operated by Anthropic and reached through a Google Cloud project, which has features for both problems. Mid-conversation system messages suit the chapter changes and are supported without a beta label. Their related features, mid-conversation tool changes and turn-scoped system messages, are in beta.

For the growing history, the candidates are context editing, threshold compaction and on-demand compaction with its tool runner compaction helper, all beta. Message threads and Resumable Messages are also offered in beta. Before replacing the trimming code, the developer checks the **Availability** section of each feature's page for the narrator's model.